**I've been appending the return value of `AgentMessageText` to a `strings.Builder` on each delta. Sound approach for Managed Agents live previews in Go?**

No, that would repeat text. `AgentMessageText`, a method on `anthropic.BetaManagedAgentsEventAccumulator`, returns everything accumulated so far for the message, so each call already includes the earlier pieces. Replace what you display with the latest value. Its argument is the `EventID` of the `event_delta` you are handling.

The accumulator also needs the whole stream: call `Accumulate` on every event, regardless of type.

```go
var acc anthropic.BetaManagedAgentsEventAccumulator

// for each streamed event
acc.Accumulate(event)

// when the event is an event_delta
text := acc.AgentMessageText(event.EventID)
```

This assumes the Claude Managed Agents stream was opened with `EventDeltas: []anthropic.BetaManagedAgentsDeltaType{"agent.message"}`.